Worried about lost data, the maintainer of a greenhouse monitoring agent drafted a patch that rebuilds soil lab results whenever the stored conversation has to be reconstructed. The agent uses async tools together with the SDK's message thread helper.

That patch isn't needed. Message threads are a beta Messages API feature (header `message-threads-2026-08-12`) and are best-effort, so a conversation sometimes has to be replayed in a new thread. When the helper performs the replay, it resends a running result (for a call still in progress) or a late result (delivered on a later turn) as you sent it.

One different case does need handling in the agent's code. If a helper call fails before a response starts, including with an API error, the helper drops that call's messages, and you send them again.